**Showing a predicted next prompt in a TypeScript Agent SDK app**

To offer users a guess at what they will type next, enable `promptSuggestions` in the Claude Agent SDK and listen for messages with `type: "prompt_suggestion"`. The predicted text is in the `suggestion` field and follows the turn it relates to. Don't expect one every time, because Claude Code skips suggestions on certain turns and no such message is sent for those. The type name is `SDKPromptSuggestionMessage`.

```typescript
if (message.type === "prompt_suggestion") {
  console.log(message.suggestion);
}
```